**Deciding whether a server may reply with a task**

Authors of Model Context Protocol (MCP) servers can hand back a task for slow work, but Claude Code accepts one only for certain calls. Check each `tools/call` request individually. On a connection using protocol revision 2026-07-28, read `params._meta["io.modelcontextprotocol/clientCapabilities"]` and look under `extensions` for this entry:

```json
"io.modelcontextprotocol/tasks": {}
```

Its absence means the call can't become a task, and replying with one fails with `Unsupported result type 'task' for tools/call`. The messages to send when it's present come from the MCP tasks extension.